**Q: How do I make a heading in Notion that has content tucked under it, using the API?**

Use a toggleable heading. The Notion API reference in the notion-api skill of Anthropic's claude-tag-plugins repository lists three heading blocks, `heading_1`, `heading_2` and `heading_3`, and all of them take the payload `{rich_text, color, is_toggleable}`. The `rich_text` field is the array of rich-text objects holding the heading's words. Toggleable headings can have children, which are blocks nested beneath them. Here is a second-level toggleable heading as an element to append, with `type` and the matching payload key:

```json
{"type": "heading_2", "heading_2": {"rich_text": [{"text": {"content": "Details"}}], "is_toggleable": true}}
```